`response.content[x].input` holds the validated arguments of a tool call in the Anthropic Python SDK when strict tool use is on (`strict: true` on the tool) and the block at position `x` is a `tool_use` block. The `input` matches the tool's `input_schema` when the stop reason is `tool_use`. A call to a strict `get_weather` tool includes these fields:

```json
{
  "type": "tool_use",
  "name": "get_weather",
  "input": {
    "location": "San Francisco, CA"
  }
}
```